**`$client->beta->files` and `$client->beta->skills` since PHP SDK 0.45.0**

`$client->beta->files` and `$client->beta->skills` are the beta Files and Skills services of the Anthropic PHP SDK. Version 0.45.0 (2026-08-31) stopped them from sending the `files-api-2025-04-14` and `skills-2025-10-02` headers. Since then they return the same shapes as `$client->files` and `$client->skills`, delivered as `Anthropic\Beta\…` classes. One exception applies outside the SDK services: raw HTTP requests that still send those headers keep receiving the beta shapes.

```php
// Sends no files-api-2025-04-14 header since 0.45.0
$page = $client->beta->files->list();
```